**`usage.active_seconds` as the basis for runtime cost**

`usage.active_seconds` is the running time on which a Claude Managed Agents (beta) session's runtime cost is priced, at a list rate of $0.08 USD per hour. That cost is one part of the session's list cost, alongside model tokens and web searches. At the session level, the field does not add up each thread's time: a period in which several concurrent threads are active contributes once.